To run Claude Opus 5 without thinking, keep the effort level at `HIGH` or below, meaning `LOW`, `MEDIUM` or `HIGH` from `OutputConfig.Effort` in the Java SDK. The top two levels, `XHIGH` and `MAX`, cannot be paired with disabled thinking on this model, and the Claude API answers that pairing with a 400. The class subject to this limit is `ThinkingConfigDisabled`.